# Review of a draft offboarding checklist for Claude for government

An organization owner submitted this checklist for removing people through the organization admin portal:

```text
1. Users page > card > … > Deactivate
2. End sign-in at the identity provider
3. Done: keys and Claude Desktop data go away with the account
```

**Lines 1 and 2 are reversed.** End the person's sign-in at the identity provider first. Selecting **Deactivate** in the **…** menu on their card on the **Users** page comes second.

**Line 1 won't work for everyone.** The action is off for two kinds of people. A Primary Owner, the highest organization role, needs a role change first, and the organization's only active Primary Owner can't be demoted until a second person is promoted. A tenant administrator needs their admin access removed first.

**Line 3 is wrong about keys.** No admin API key is revoked by deactivation. Every key the person could have seen remains usable until someone revokes it.

**Line 3 is also wrong about data.** Claude Desktop conversations and projects stay on the devices the person used. The Claude Desktop documentation explains how to remove them under Removing data.

Revised version:

```text
1. If Primary Owner: change role. If tenant administrator: remove admin access.
2. End sign-in at the identity provider
3. Users page > card > … > Deactivate
   (if "Managed by your identity provider": deactivate in the directory)
4. If the directory lists them: deactivate or remove the entry
5. Revoke admin API keys they could have seen
6. To remove Claude Desktop data from their devices: see Removing data
```